**Continuing thinking that Claude didn't finish**

A developer may look in `content` for a partly written `thinking` block, hoping to return it to the Claude API so that the model carries on. When Resumable Messages is enabled, that block isn't there: it is excluded from `content`, it was never signed, and resending it isn't possible. The single way to continue the interrupted thinking is the token that belongs to the Resumable Messages feature.